**Q: We got documents through disclosure in an English case. A colleague says we can freely reuse them for a different claim. What does the litigation-legal `/claim-chart` skill say about that?**

It says otherwise. According to the skill, in Anthropic's anthropics/claude-for-legal repository, documents obtained through disclosure in England & Wales are subject to the implied undertaking under CPR 31.22. They may be used only for the purpose of the proceedings in which they were disclosed. The skill lists three exceptions: the court grants permission, the disclosing party consents, or the document has been read in open court. It states that using the documents for a different matter, a different claim, or a commercial purpose without permission is a contempt.